The log from a ski-rental shop's agent looked odd. In one turn, Claude asked for a click in the desktop booking program, some typing there, and then a visit to a snow-report page. The click failed and the typing never ran, yet the snow report loaded. The developer suspected a bug.

This is how the tool runner treats the browser and computer toolsets, which are in beta in Anthropic's Python and TypeScript SDKs. Each call names its toolset, `browser` or `computer`, and a failure causes skipping only inside that toolset. Once the `computer` click failed, the runner skipped the later `computer` calls of that turn, which explains the missing typing. The `browser` call belonged to the other toolset, so it ran. The rule works in the other direction too: a failed `browser` call skips the turn's later browser calls and leaves its computer calls alone.